**`mrtr-showcase-http.json`: `mrtr_confirm`, `mrtr_two_step` and `mrtr_sample`**

`test-servers/configs/mrtr-showcase-http.json` is a test server config in the MCP Inspector repository. It bundles every shape of multi-round tool result (MRTR, where a tool returns `input_required` and the client retries) into one modern-era (2026-07-28) server. `mrtr_confirm` runs a single elicitation round. `mrtr_two_step` runs two elicitation rounds threaded through `requestState`. `mrtr_sample` embeds a sampling request, which is routed to the Sampling panel. With the test servers built, start it from the repo root:

```bash
node test-servers/build/server-composable.js --config test-servers/configs/mrtr-showcase-http.json
```